Priya maintains internal tooling at a logistics company, mostly in Go, and her team uses Claude through an API account. She wants to know whether she can handle the company's organization settings from the same language as the rest of her tools.

She can, through the Admin API, which is Anthropic's interface for managing an organization. On Aug 26, 2026, Anthropic announced that the Admin API was available in the ant CLI, a command-line tool, and in seven SDKs: Python, TypeScript, C#, Go, Java, PHP, and Ruby. Go is on that list, so Priya can work from the Go SDK, or use the ant CLI when a terminal suits the job better. The release was labeled a beta, and it applies to API accounts.